**The `storedVersions` query and the four names it runs against**

`{.status.storedVersions}` is the JSONPath that prints a CRD's stored API versions when you check a Google Kubernetes Engine cluster running self-hosted Claude Managed Agents for the old `v1alpha1` Agent Sandbox API:

```bash
kubectl get crd sandboxes.agents.x-k8s.io -o jsonpath='{.status.storedVersions}'
```

One custom resource definition (CRD) isn't the whole check. Run it again for `sandboxclaims`, `sandboxtemplates` and `sandboxwarmpools`. These three take the suffix `.extensions.agents.x-k8s.io`, which differs from the suffix on `sandboxes`.